**Launch checklist: a Managed Agents deployment with your own tools and environment**

This list is for a team that runs an agent on Claude Managed Agents (beta, header `managed-agents-2026-04-01`), supplies tools over MCP and hosts the environment itself.

**MCP servers**

- [ ] Each server fits one of two supported kinds: a remote MCP server that exposes an HTTP endpoint, or a private MCP server reached through MCP tunnels.
- [ ] Each server supports MCP's streamable HTTP transport, which is the one a server should offer.
- [ ] Any server limited to the SSE transport is noted as such. That transport is deprecated, but the server still works because Managed Agents falls back to SSE automatically, so it does not block launch.

**Environment**

- [ ] The environment is of type `self_hosted`, and a prebuilt self-hosted worker drives it.
- [ ] Someone has reviewed the workers' `ant beta:worker` CLI flags, environment variables, filesystem paths and SDK helper options.
- [ ] Results for `agent_toolset` calls are accounted for. In `self_hosted` sessions the integration must provide them as `user.tool_result` events, which the SDK helpers and CLI do automatically.

**Usage tracking**

- [ ] The event consumer recognizes `span.model_request_start` as the beginning of a model inference call and `span.model_request_end` as its completion.
- [ ] Token counts are read from the end event. The field is `model_usage`, spelled `modelUsage` in Java and PHP and `ModelUsage` in C# and Go.